**Sharing your screen versus viewing someone else's in the Zoom Video SDK for Linux**

Sending a screen share and receiving one use different objects. To see what another participant shares, subscribe to the pipe returned by that user's `GetSharePipe()`. To share your own screen, stop it, or check whether you are currently sharing out, call `startShare()`, `stopShare()` or `isSharingOut()`. The partner-built Zoom plugin's singleton-hierarchy guide, in the anthropics/knowledge-work-plugins repository, places those three calls on the Share Helper, `IZoomVideoSDKShareHelper`, obtained from the SDK object with `getShareHelper()`.

```cpp
IZoomVideoSDKShareHelper* share = video_sdk_obj->getShareHelper();
bool canShare = share->isSharingOut() == false;
share->startShare();
```